Two code paths in a real-estate listing app broke on the day it moved to Claude Opus 5.6: the nightly Python job that reads `response.content[0].text`, and the live preview that streams a listing into the browser.

Both assume that the opening content block is text. Thinking is on for every Claude Opus 5.6 request, so `thinking` blocks can come first in a Messages API response. The fix is to select blocks by their `type` and ignore their position:

```python
response = client.messages.create(
    model="claude-opus-5-6",
    max_tokens=16000,
    messages=[{"role": "user", "content": "Write a listing for a two-bedroom loft."}],
)

for block in response.content:
    if block.type == "text":
        print(block.text)
```

The live preview needs the matching change. A stream handler that treats the first block as text breaks too, so it should check each block's `type` before it shows anything as listing copy.